**Review comments on a cost-reduction report for a Claude app**

The draft report covers an eval-driven search that picked a model, a prompt and an effort level in sequence. It then proposes a reviewer model as a follow-up.

**Headline number.** The draft builds its headline from the score that won each round. Three sequential selections, each made on the data that chose it, overstate the combined win. Please report the final joint confirm instead, the run that tests the whole (model, prompt, effort) configuration together. It is judged on the same adoption gates as every round: quality band, cost margin and mechanism.

**Round with an unexplained saving.** One prompt edit was kept because the bill dropped, although the effect it predicted never appeared in the measurements. A cost win with the wrong mechanism is a rejection, since the confound behind it will not last in production.

**Round with a tie.** Another edit was kept because it behaved as predicted, yet its cost matched the incumbent's. A cost tie with the right mechanism is also a rejection, because the edit didn't bite.

**Reviewer model proposal.** Adding a second model makes this a multi-model topology, which needs a task-shape preflight first. The draft argues that the second model will lend its capability to the first, but capability does not transfer between models. Verification does. If the task has a visible, checkable artifact, the proposal fits a documented exception and the preflight is justified. Please identify that artifact or drop the proposal.